**Predicting which reasoning survives several Claude model switches**

To know what reasoning a destination model will read, list every model that produced thinking in the conversation history and evaluate each one against that destination. Claude Opus 5.6, for instance, reads blocks from Claude Haiku 5.5 but not from Claude Fable 5.1, so in a history with both, it uses only the Haiku 5.5 blocks. You don't need separate model compatibility rules for Claude Platform on AWS, Google Cloud, or any other platform. The feature that governs this, preserved thinking, treats model switches the same everywhere.